**Our proxy strips fields it doesn't recognize and rewrites some IDs. Will that matter for server-side Auto mode checks in Claude Desktop?**

It will. For server-side Auto mode checks (`inferenceGatewayAutoModeServerChecks`) in Claude Desktop on third-party (3P), the LLM gateway has duties in both directions. On requests, it must forward the `anthropic-beta` value and `safeguards`, the session details that let the provider check risky actions. On responses, it must return `safeguard_results` and tool-use IDs. All of these must pass through unchanged.

A built-in check reviews risky actions other than Claude tab Manual shell commands while the key is off, until Anthropic ends it. Without that built-in check, a result that your proxy drops can block actions that are safe.